`type` is the field on each Claude Messages API content block that code should use to find the answer. With thinking on, `thinking` blocks can come before the `text` blocks. With adaptive thinking, Claude can also skip thinking for a request that doesn't need it, which leaves no `thinking` block at all. A block's position is therefore unreliable. This Anthropic Python SDK example for Claude Opus 5.6 works in both cases:

```python
import anthropic

response = anthropic.Anthropic().messages.create(
    model="claude-opus-5-6",
    max_tokens=16000,
    thinking={"type": "adaptive"},
    messages=[{"role": "user", "content": "What is a mutex?"}],
)
print(next(block.text for block in response.content if block.type == "text"))
```